**Visual scaffold requirement in `k12-lesson-plan-creation`**

The `k12-lesson-plan-creation` skill for Claude for Teachers requires every English language arts lesson to include at least one visual scaffold that appears concretely on the student page. The scaffold is either a `fill_table` organizer or an annotation key. It is registered in `shared` and pulled via `from_shared`, so that the same scaffold shows up in the lesson plan with the teacher-facing rationale beside it. The skill also tells Claude to keep overall timing and the timing of each lesson part realistic, and not to overload the lesson.